Requests sent without a profile aren't attributed to any customer on the Claude API. A reseller of API access that wants a message counted as Example Corp's first registers that company, one profile for the company rather than one per person, and then names the profile on each request for it. In the Python SDK, with `client` as the SDK client, the profile's `id` goes into the `user_profile_id` argument:

```python
profile = client.user_profiles.create(
    name="Example Corp",
    access_type="passthrough",
    external_user_details={"reference_id": "cust-123"},
)
message = client.messages.create(
    model="claude-opus-5-6",
    max_tokens=16000,
    messages=[{"role": "user", "content": "Hello"}],
    user_profile_id=profile.id,
)
```